### Are domain lists frozen when a multiagent session starts?

*I was told that web filters are fixed for the life of a multiagent Claude Managed Agents session. A site needs blocking for all my agents now. Must I start over?*

Only the roster agents' own lists are fixed. The coordinator's `allowed_domains` and `blocked_domains` can change: update the tools of the session while it is idle, and the new lists apply to every thread from its next turn. Block-lists union across agents, so a domain added to the coordinator's `blocked_domains` for `web_search` or `web_fetch` binds the roster agents too.

A roster agent, meaning an agent that the coordinator can call, keeps its own lists as they were defined at session create. Loosening the coordinator's lists therefore does not undo a restriction that the roster agent set itself.